**Q: One of my miniprotein designs falls outside a reference range on the binder-gauntlet back-tests page. Should I drop it?**

Not on that basis alone. The page (`binder-gauntlet/backtests.md` in Anthropic's `anthropics/life-sciences` GitHub repository) lists computed developability descriptor ranges for 24 public reference proteins, 16 of them marketed or clinical-stage, so that a de novo design dossier can be read against them. Its wording is that "outside" is "a prompt to look, not a verdict". On several rows the outside is the favourable side: less hydrophobic surface or fewer chemical liabilities than any reference. The page also warns that "sixteen survivors validate no threshold", so the edges of a range are not pass or fail cut-offs.